Rosa manages a small accounting office and has a long wish list for a new Claude Cowork plugin, which is a self-contained directory that extends Claude with skills, agents, hooks and MCP server integrations. She wants help with month-end closing, invoice checks, automatic reminders and connections to several outside tools, and she wonders whether to build all of it at once.

The create-cowork-plugin skill, part of the cowork-plugin-management plugin in Anthropic's knowledge-work-plugins repository on GitHub, advises against that. Its first best practice is to start small, beginning with the minimum viable set of components. The reason it gives is that "a plugin with one well-crafted skill is more useful than one with five half-baked components." Following that advice, Rosa would pick the job that matters most, such as month-end closing, and build one careful skill for it.